Finding a property is the job of two tools among the 21 that Cotality's MCP server lists in the Claude marketplace. When the starting point is an address, the matching tool name is `clip-find_property_by_address`. Its companion lookup tool is `clip-find_property_by_clip`. Together the pair forms the whole `clip-` group, one of six prefix groups in Cotality's tool list.